`merchant_agent_sdk`, the Claude Agent SDK runtime for the merchant agent in anthropics/commerce-agents, differs from the Messages API runtime in when UI arrives and where store context comes from. Presentation payloads, including the preview card for a staged change, are returned in `result.ui` after the turn, and staged changes are read from `toolset.pending_host_approvals()` instead of from a stream event. There is no Merchant context block: tool results such as `get_business_snapshot` and `recall_memories` carry the store context, and one tool description is adapted to say so.